A game developer has two numbers on his Claude Code status line and no idea whether they are good. One is `cache_read_input_tokens`, the tokens served from the prompt cache on a turn. The other is `cache_creation_input_tokens`, the tokens written to it.

He should compare them. When reads are large relative to creation, prompt caching is working well. When creation stays high turn after turn, something is changing in the prefix, which is the start of each request that the API matches against content it recently processed. That match is exact, so a change anywhere in the prefix recomputes everything after it. His next step is to look for an action that invalidates the cache, such as a change to the set of loaded tool definitions.